**`ant messages create` for scanned-PDF text extraction, piece by piece**

`ant messages create`, from Anthropic's `ant` CLI, can send a local scan to `claude-opus-5-6` and print the extracted text:

```sh
ant messages create --model claude-opus-5-6 --max-tokens 1024 \
  --message '{role: user, content: [
    {type: document, source: {type: base64, media_type: application/pdf, data: "@./scan.pdf"}},
    {type: text, text: "Extract the text from this scanned document."}
  ]}' \
  --transform 'content.#(type=="text").text' -r
```

`"@./scan.pdf"` inlines the file, base64-encoded automatically. `--transform` applies a GJSON path to the reply and selects the block by type, because the first block can be thinking. `-r` prints the string unquoted.